One response at a time is how a Java program consumes the output of a finished Claude message batch. The program opens the results as a resource in try-with-resources, then hands a lambda to `results.stream().forEach(...)`, which receives each `MessageBatchIndividualResponse` in turn:

```java
try (StreamResponse<MessageBatchIndividualResponse> results =
        client.messages().batches().resultsStreaming(batch.id())) {
    results.stream().forEach(response -> {
        String id = response.customId();
        System.out.println("Received " + id);
    });
}
```

In the Anthropic Java SDK's Message Batches API support, the method that opens this `com.anthropic.core.http.StreamResponse` is `resultsStreaming(batch.id())`.